# Architecture Decision Record: Claude API Identity for Batch Hosts Outside the Cluster

**Status:** accepted

## Context

A transcription pipeline runs on bare-metal hosts and a few virtual machines, each with SPIRE Agent installed. SPIRE is the reference implementation of the SPIFFE workload identity standard. The pipeline has to call the Claude API through Workload Identity Federation (WIF). The team also operates a Kubernetes cluster without SPIRE, and it has not deployed an OIDC discovery endpoint for the trust domain.

## Decision 1: WIF with SPIFFE for the batch hosts

SPIRE-based federation covers any place where SPIRE Agent runs, including virtual machines, bare-metal hosts and Kubernetes pods. The cluster is treated separately. Because it lacks SPIRE, its workloads would use WIF with Kubernetes and the cluster's native projected service-account tokens.

## Decision 2: `inline` key registration

Two modes were considered for the federation issuer.

- **`discovery`:** Anthropic reads an OIDC discovery document for the trust domain. This calls for a publicly reachable HTTPS URL within Anthropic's URL field constraints, served in SPIRE by the OIDC Discovery Provider.
- **`inline`:** the trust domain's JSON Web Key Set (JWKS) is exported and registered with the federation issuer directly, in place of a public discovery endpoint.

The team chose `inline` because it runs no such endpoint today. Tokens still need an `iss` claim equal to the registered `issuer_url`.

## Preconditions

1. The SPIRE deployment is already issuing workload identities.
2. A registration entry exists for each pipeline workload that calls the Claude API.
3. Those workloads can obtain JWT-SVIDs, the signed JSON Web Token form of a SPIFFE identity.